Improving an existing Claude skill begins with putting it to work on real tasks. The second move is noticing where struggles or inefficiencies appear. Third comes identifying what should be updated, whether in SKILL.md (the skill's required file of metadata and instructions) or in the bundled resources (its optional scripts, references and assets). Finally, the changes are implemented and the skill is tested again. These four steps form the iteration workflow under Step 6, "Iterate", of the skill-creator guide, which is kept in the plugin-dev plugin of the anthropics/claude-plugins-official repository.